**The lifecycle of a Zoom Video SDK for Web client**

Anthropic's knowledge-work-plugins repository includes a partner-built Zoom plugin, and that plugin's video-sdk skill contains an architecture guide for the Zoom Video SDK for Web. The guide describes the SDK's lifecycle as strict: Create client → Init → Join → Get Stream. Only after those four steps does an app use features and listen to events.

Two objects carry the work. The client is a singleton, meaning that repeated calls to `ZoomVideo.createClient()` return the same instance. The media stream, which holds the video, audio and screen-sharing methods, is obtained from the client with `getMediaStream()`. That call must never happen before `join()` completes, because the stream is available only after the join.

```javascript
import ZoomVideo, { VideoQuality } from '@zoom/videosdk';

const client = ZoomVideo.createClient();
await client.init('en-US', 'Global', { patchJsMedia: true });
await client.join(topic, signature, userName, password);
const stream = client.getMediaStream();
```

The guide adds two further principles. It calls the SDK event-driven, so an app renders participant videos by listening for events. It also says that all SDK operations are async and should be called with `await`.

Rendering shows both principles together. `attachVideo()` attaches a user's video and returns an element, which the app places in the page, and `detachVideo()` detaches that user's video again. A listener on the client decides which of the two to call:

```javascript
client.on('peer-video-state-change', async (payload) => {
  if (payload.action === 'Start') {
    const element = await stream.attachVideo(payload.userId, VideoQuality.Video_360P);
    container.appendChild(element);
  } else {
    await stream.detachVideo(payload.userId);
  }
});
```